A geologist's field-survey tool is packaged as a local MCP server that loads a large index before it is ready. On the team's older laptops that takes about three minutes, and the administrator, Wei, wants Claude to wait long enough for it.

The setting in Claude Desktop on 3P is `startupTimeoutSec`. It belongs in a `stdio` (local command) entry of the `managedMcpServers` key and sets the maximum wait, in seconds, for the server to start and list its tools. It is an integer with a default of 120, which is shorter than this server needs, so Wei raises it:

```json
{
  "name": "field-survey",
  "transport": "stdio",
  "command": "/opt/survey/survey-mcp",
  "startupTimeoutSec": 240
}
```

The wait covers both steps, so the value must allow for starting the server and for listing its tools.